**Placeholders in an unattended security scan skill**

Mireille maintains her team's build pipelines and is reading the instructions behind the pull request security scan they are considering. The file locations in it contain a dollar-sign variable, and she wonders whether someone is meant to fill them in by hand.

The file is the `ci-review` skill of the Claude Security plugin, at `plugins/claude-security/skills/ci-review/SKILL.md` in anthropics/claude-plugins-official. It is the scan that the plugin's GitHub Action runs. Its heading for these entries reads "Environment and Paths (substituted at invocation, use verbatim)", so the substitution happens when the skill is invoked, and the skill says to use the paths exactly as given.

Four names are defined: SCRIPTS, REPORT SPEC, PATCH SPEC and PATCH REVIEW BRIEF. Every one of them sits under `${CLAUDE_PLUGIN_ROOT}`. The first entry shows the shape that they share:

```
- [SCRIPTS (helper scripts directory)](${CLAUDE_PLUGIN_ROOT}/scripts)
```